A half-written shell script sits in the repository of a marina berth-booking system. Its author meant it to regenerate the server certificate for Claude's connection to the cluster every so often.

With programmatic access, the script is unnecessary. The Anthropic Helm chart for MCP tunnels on Claude Platform (research preview, access by request) includes a CronJob that runs daily and renews the server certificate as needed. Renewal happens locally, and the job does not call the Tunnels API.

The CronJob runs under a different ServiceAccount from the setup component, with a name also derived from Helm's `fullname`. That account needs only Kubernetes RBAC permissions, which the chart grants. The Workload Identity Federation rule created for the setup component therefore does not have to cover the renewal job.